**Q: Listing workspaces for a federation rule: which ID goes in the URL, rule or workspace?**

The rule's ID. The Claude API's List Federation Rule Workspaces endpoint has a single path parameter, `federation_rule_id`, a string that identifies the federation rule whose workspaces you want. It sits between `federation_rules` and `workspaces`:

```
GET /v1/organizations/federation_rules/{federation_rule_id}/workspaces
```

No workspace ID appears in the path. Workspace IDs are what comes back, for the workspaces where that rule is explicitly enabled. Authenticate the request with an OAuth access token that has the `org:admin` scope, since Admin API keys are not accepted here.